**Q: Where is the origin for annotation coordinates in the PDF Viewer plugin, and what numbers put a signature near the bottom right?**

The coordinate origin is the top-left of the page. The tips in the `/pdf-viewer:sign` command, from Anthropic's anthropics/knowledge-work-plugins repository, give around `x: 400, y: 700` as a typical bottom-right signature position on US Letter. That figure is approximate and is stated for US Letter pages. If the placement turns out to be off, the command's workflow has Claude take a screenshot of the page with `get_screenshot` and adjust the position through `update_annotations`.